# Support reply: `display` rejected on Claude Sonnet 5.5

**Ticket.** "Our agent runs on `claude-sonnet-5-5` through the Claude API with thinking turned off by `"between_tools"`. We added `display` to the `thinking` object, and every call now fails with 'Extra inputs are not permitted'. What did we break?"

**Reply.** The new field is the cause. Claude Sonnet 5.5 takes `"between_tools"` in place of `"disabled"` to turn thinking off, and both values have to travel as `type` alone. Adding `display` produces a 400 `invalid_request_error` of this form:

```text
thinking.{type}.{field}: Extra inputs are not permitted
```

`display` is one of three fields that trigger this message. `budget_tokens` and `block_binding` are refused in the same way, whether the type is `"between_tools"` or `"disabled"`, so check your request builder for those as well.

Reduce the object to a single key and keep effort at `high` or lower:

```json
{
  "model": "claude-sonnet-5-5",
  "thinking": {"type": "between_tools"},
  "output_config": {"effort": "high"}
}
```

On Claude Opus 5 or Claude Haiku 5.5, which take `"disabled"`, the stripped object is `{"type": "disabled"}`.

One reading tip may save you a second ticket. The API's effort errors say "thinking is disabled" even when the request sent `"between_tools"`, so that wording applies to your agent too. Where such a message ends with "or enable thinking", it is pointing to adaptive thinking, which you get by leaving out `thinking` or by sending `{"type": "adaptive"}`.

With `"between_tools"`, the notes that Claude Sonnet 5.5 writes between tool calls still arrive as `thinking` blocks with summary text. Send them back unchanged with the rest of the turn.